`localhost:8080` is an example of an MCP server name that Claude Opus 5.6 rejects when a request uses the MCP connector. The name contains a colon, and the request fails with a 400 error. By contrast, `example-mcp` works as it is, like other short names built from ASCII letters, digits, hyphens, and underscores. The restriction matters to anyone migrating from Claude Opus 5.5 or earlier Opus models back to Claude Opus 4.1, or from Claude Sonnet 5.5 or Claude Sonnet 5.